**If a session appears in a project's session list, it gets deleted when the project does, right? Ours started life as a classic project.**

Being listed under the project is no guarantee. After a classic project is upgraded to the new projects experience, the Compliance API shows the sessions from before the upgrade under the new project, and it keeps listing them there until the project is deleted. Those pre-upgrade sessions can remain after a Delete project call. The list is imperfect in the other direction as well: it can leave out some older sessions that the delete can still remove. Both points apply to Claude Enterprise organizations, the only ones with access to these endpoints.